**Our automation runs as service accounts. Do I manage their workspace membership through the same `/members` routes as human users?**

The Claude API beta reference gives service accounts their own set of workspace member endpoints, under `/service_accounts`:

```
GET    /v1/organizations/workspaces/{workspace_id}/service_accounts
POST   /v1/organizations/workspaces/{workspace_id}/service_accounts
GET    /v1/organizations/workspaces/{workspace_id}/service_accounts/{service_account_id}
POST   /v1/organizations/workspaces/{workspace_id}/service_accounts/{service_account_id}
DELETE /v1/organizations/workspaces/{workspace_id}/service_accounts/{service_account_id}
```

The first two list and create service account workspace members. The last three retrieve, update and delete a single one by its service account ID. All five require an OAuth access token with the `org:admin` scope, and none of them accepts Admin API keys.